Where the code runs points to the kind of Claude API credential to use in a ticket routing project. A developer trying out a ticket classification prompt on their own machine can authenticate with CLI sign-in. When the classifier runs as a service, the matching choice is Workload Identity Federation. Having a credential such as one of these is a prerequisite for routing customer support tickets with Claude.